**I'm new to mapping tools. I think the TomTom Maps plugin for Claude has both a regular geocoding tool and a reverse one. Did I get that right?**

You did. The TomTom Maps MCP Server, offered as the TomTom Maps plugin in the Claude marketplace, has two geocoding tools. One is named tomtom-geocode and the other is named tomtom-reverse-geocode. They are the first two entries among the 15 tools on the plugin's listing, and geocoding also appears in the listing's short description of the plugin, which reads "TomTom maps, routing, geocoding & traffic data."